**Q: I just removed someone from our Enterprise Admin Console organization. What happens to Claude Code on their machine, especially if they still have a session running or never logged out?**

Anthropic revokes their Claude Code sign-in, so sessions they start afterward don't use your connection, the provider or gateway on your **Connection** page.

An open session is the exception. It can go on using your connection until the developer exits it.

If they didn't sign out beforehand, Claude Code won't start on their computer until they either run `claude auth logout` or sign in to their own account. Removal from the organization also doesn't alter their access to your provider or gateway, which you remove separately, as the first offboarding step.